A subscription that Claude Code doesn't recognize, an organization that has been disabled, or a login that keeps looping can be an account problem instead of an installation problem. When troubleshooting hasn't resolved it and the trouble is on the account side, the route is to contact Anthropic support. Follow the "How to get support" article, located at https://support.claude.com/en/articles/9015913-how-to-get-support, for how to do so.